At a coffee roaster, the agents are answering again after a database restore, but loose ends remain: a weekly stock report is still on hold, some uploaded price sheets may be empty, and sales wants yesterday's data.

A self-hosted Claude Managed Agents restore finishes with three tasks that match these worries.

For scheduled deployments that you paused, ask their creators to unpause those that they still want.

If you use the Files API, list the files whose contents are gone, following the instructions shipped in the new release's archive for this command:

```
cma-server files audit
```

As for yesterday's data, what clients wrote after the backup is still in the database whose name ends in `_upgraded`. Drop that database once you no longer need what it holds.